**`refuse_set` attribute on Claude Desktop's sandbox event**

`refuse_set` is an attribute of `desktop_ssh_sandbox_check_failed`, the OpenTelemetry event that Claude Desktop sends for a failed sandbox check in an SSH remote session. It is `true` when Claude Desktop sent the `refuse` requirement with the session's start. That requirement comes from setting `sshHostSandboxUnavailable` to `refuse`, which stops sessions on hosts where the policy's sandbox can't start. In all other cases the attribute is absent. Two such cases are a session through a launcher on the host that locates Claude Code, and a process that started before the key was set.